Accurate cost tracking under Claude's threshold compaction beta (`compact-2026-01-12`), which summarizes older context automatically, has to include the tokens spent on the summary. In the response below, the top-level counts match only the `message` step and omit the 180,000 input and 3,500 output tokens of compaction. The billed total is the sum across all entries of `usage.iterations`.

```json
{
  "usage": {
    "input_tokens": 23000,
    "output_tokens": 1000,
    "iterations": [
      { "type": "compaction", "input_tokens": 180000, "output_tokens": 3500 },
      { "type": "message", "input_tokens": 23000, "output_tokens": 1000 }
    ]
  }
}
```